**Naming the access-token audience with an RFC 8707 identity provider**

When an identity provider supports RFC 8707 and Claude Desktop on 3P sends access tokens (`bearerTokenType` of `access_token`), the gateway or proxy's audience can be stated through the `resource` attribute of `inferenceGatewayOidc`. It accepts an https URL or an AD FS relying-party identifier. Outside those two conditions it should not be used, and Entra ID deployments leave it empty because scopes decide the audience there. Plan changes ahead, since a new value forces users to sign in again. `inferenceGatewayOidc` is deprecated yet still functional.